Once an investment firm has built agents with the Claude Agent SDK, a software development kit, it has a choice about where they run. It can operate them in its own environment, or it can have Anthropic host them. The hosted route described in Anthropic's guide "The AI investment firm" is a beta offering named Claude Managed Agents.